The IDMP Plugin, a TDengine IDMP plugin in the Claude plugin marketplace, includes these skills: `idmp-ai`, `idmp-analysis`, `idmp-annotation`, `idmp-attribute`, `idmp-dashboard`, and `idmp-data`. Every one of these names starts with the prefix `idmp-`, and the second part identifies the area covered: AI features, analyses, annotations, attributes, dashboards, and data import/export, in that order.